**When the login must return to one exact address**

Devon maintains an internal ticketing service whose login system only sends users back to addresses that were registered beforehand. He registered `http://localhost:8080/callback`, but connecting Claude Code to the service doesn't line up with it.

The service is an MCP (Model Context Protocol) server that uses OAuth, and the registered address is its redirect URI, where the browser returns after login. By default, Claude Code picks a random available port for this OAuth callback, which doesn't suit servers that require a specific redirect URI registered in advance. The `--callback-port` flag of `claude mcp add` fixes the port so that it matches a pre-registered URI of the form `http://localhost:PORT/callback`:

```bash
claude mcp add --transport http \
  --callback-port 8080 \
  my-server https://mcp.example.com/mcp
```

On Claude Code v2.1.229, a redirect URI mismatch can still occur because that version sent `127.0.0.1` in place of `localhost`; v2.1.231 restored the `localhost` form.